**Highlighting the exact sentence in a transcript**

Beatriz produces a podcast and keeps episode transcripts as plain text. Her Python app asks Claude, through Google Cloud's Vertex AI, questions about an episode, and she wants the supporting lines lit up in yellow in the transcript view. Her current approach guesses at matches by keyword and often marks the wrong paragraph.

Claude's citations feature gives her positions to work from. She sends the transcript as a document block whose `source` has type `text` and media type `text/plain`, with a `title` and `"citations": { "enabled": True }`. For plain text documents, Claude returns `CitationCharLocation` objects instead of the page locations used for PDFs. These objects provide character positions within the text, so her app can highlight the exact sentences or paragraphs Claude referenced rather than guessing from keywords.